**YouTrack plugin for Claude**

The YouTrack plugin is listed in the Claude marketplace under the tagline "Plan and track work in YouTrack." It connects Claude to YouTrack. With that connection, Claude can find and summarize issues, create and update work, and manage assignees, links, tags and comments. The plugin also lets Claude log time, and it lets Claude search or update knowledge base articles. According to the listing, the plugin requires automatic OAuth client registration in YouTrack.